A fitness-coaching app streams workout plans from the Claude API. When a plan breaks off, the developer wants to know whether the monthly spend cap was the cause, but the branch for that code's class never fires mid-stream.

Errors after a stream starts arrive as error events, which a code-specific class doesn't catch. An event can still carry an error code, and the latest SDKs expose it. Python reads `error_code`, TypeScript `errorCode`, C# `ErrorCode`, Java `errorCode().orElse(null)`, PHP `getErrorCode()`, Go `ErrorCode()` and Rust `error_code()`.

Compare that value with the code to handle. For the spend cap, this is `"enforced_spend_limit_reached"`. Ruby compares with `:enforced_spend_limit_reached`, Go with `anthropic.ErrorCodeEnforcedSpendLimitReached`, and Rust with `ErrorCode::EnforcedSpendLimitReached`.

In Python, the app catches `anthropic.APIStatusError as e` around the stream and tests `e.error_code == "enforced_spend_limit_reached"`. An event might have no code, so the handler also needs a fallback path.